# Reference table: four timings for the same two edits on Claude Sonnet 5

Anthropic ran a long issue-triage agent on Claude Sonnet 5 with the 5-minute prompt cache and an 80,000-token trigger for compaction, the step that summarizes the conversation so far. One arm used the default effort throughout. The other arms made two edits that invalidate cached tokens: switching to the default effort and adding one tool.

| Timing of the edits | Date (2026) | Cost per session | Cache reads, share of prompt tokens | Labels correct of 20 |
| --- | --- | --- | --- | --- |
| None | August 24 | $0.81 USD | 91% | 14.2 |
| Mid-session, requests 12 and 17 | August 24 | $0.95 USD | 85% | 14.2 |
| First request after first compaction | August 24 | $0.75 USD | 91% | 14.2 |
| Request that triggered first compaction | August 25 | $0.92 USD | 86% | 14.7 |

**The read-share column.** Only the post-compaction timing matched the unchanged arm. Editing one step earlier, on the triggering request, made the summarization pass write the 81,000-token context to the cache, so that pass cost $0.21 USD where the post-compaction arm paid $0.04 USD.

**The mid-session row.** Its two edits caused two separate re-writes: 39,000 cached tokens for the effort change and 60,000 for the tool, $0.23 USD per session in total. One unusually cheap session ($0.82 USD) is included; without it the arm averages $0.98 USD.

**The accuracy column.** All three August 24 arms, five sessions each, scored the same average. The 14.7 comes from six sessions on the following day.